Before Monday's board meeting, Hamid, the volunteer treasurer of a community theater, has several chores. He needs last season's planning notes, the ticket figures from a spreadsheet and a packet for the other board members, and the folders holding all this are a mess. He asks himself whether an AI assistant is suited to such jobs.

The Google Drive listing in the Claude marketplace names four uses for connecting Google Drive to Claude: finding project notes, extracting data from spreadsheets, preparing meeting materials and organizing files scattered across a user's Drive. Each of Hamid's chores lines up with one of them. These uses rest on what the listing says the connection allows, namely searching documents, reading file contents, uploading new files and analyzing data.

He can start from claude.com/marketplace/plugins/google-drive and choose "Add to Claude."